**What does Claude for Legal mean by a "named agent," and how do I run one?**

A named agent in Claude for Legal (anthropics/claude-for-legal) is an end-to-end workflow agent. The README describes these agents as having job-style names and a single command to run each one. Its examples are Vendor Agreement Reviewer, DSAR Responder, Termination Reviewer and Claim Chart Builder. Vendor Agreement Reviewer, for instance, belongs to the `commercial-legal` plugin, reviews a vendor MSA against your playbook and produces a redline memo. Its command is:

```
/commercial-legal:review
```

Like every output from these plugins, the memo is a draft for attorney review.